**Q: Is a service account mandatory when connecting Claude Tag to Google Cloud?**

It's optional, and it's a choice to make before you begin setup. A Claude Tag Google Cloud identity connection works in two forms:

* **Without a service account:** Claude acts as the federated identity itself, the identity that comes out of your workload identity pool, and you grant IAM roles to it directly.
* **With a service account:** Claude acts as a service account that you create.

Your choice affects a later step in Claude's admin settings, where you either name the service account or leave that field empty. In both forms, avoid granting any permission that lets Claude run its own code as a service account, such as `iam.serviceAccounts.actAs`, because that code could obtain a Google credential that works outside Claude.